Fourteen Claude API keys have piled up at an animal shelter network after years of volunteer projects: an adoption chatbot, a newsletter helper, several hackathon leftovers. The new maintainer started a spreadsheet and began emailing former volunteers to ask which keys still run and what each one costs.

The Developer Console answers both questions, thanks to a December 4, 2024 update. That day the API keys page gained two columns, **Last used at** and **Cost**, plus sorting by any column. Sorting by **Last used at** brings the idle keys together, and sorting by **Cost** shows the expensive ones. The same update added grouping by API key on the Usage and Cost pages, so the maintainer can see the adoption chatbot's consumption and spending apart from the newsletter helper's.